`anthropic_federation_issuer` should get its signing keys through OIDC discovery rather than from inline keys in its `jwks` attribute. Inline keys rotate only when the Terraform configuration changes, which is why they're best avoided. This Claude API issuer for GitHub Actions sets no `jwks` and relies on discovery:

```hcl
resource "anthropic_federation_issuer" "github" {
  name       = "github-actions"
  issuer_url = "https://token.actions.githubusercontent.com"
}
```